After changing Claude Pro from monthly to annual billing, a subscriber may want to check that the leftover part of the monthly subscription was accounted for. The place to look is the first invoice issued for the annual plan. Any unused monthly time is credited there, and the credit is listed on its own as a separate line item.